**A retired tunnel is missing from the list**

Kenji, an IT administrator at an architecture firm, is writing up which MCP tunnels his organization has used over the year. One that was archived in the autumn does not appear in his script's output, and he suspects a bug.

The output is correct. His script calls the Admin API endpoint `GET /v1/organizations/tunnels`, which excludes archived tunnels by default. The optional boolean query parameter `include_archived` defaults to `false`; setting it to true adds archived tunnels to the results:

```bash
curl "https://api.anthropic.com/v1/organizations/tunnels?include_archived=true" \
    -H 'anthropic-version: 2026-10-21' \
    -H 'anthropic-beta: mcp-tunnels-2026-05-19' \
    -H "Authorization: Bearer $ANTHROPIC_API_KEY"
```

Kenji should note that this List Tunnels endpoint is deprecated. It keeps serving existing integrations during a migration window and will then be removed, while new integrations should use `/v1/tunnels` on the Claude API.